"All-in-one" describes the computer use tool among the Anthropic-provided tools on Claude Platform. It subsumes most of the others because its working surface is a complete desktop. Screenshots go to Claude, and Claude answers with mouse and keyboard actions. Since those are the same means a person uses at a computer, Claude can drive any application that a human can. The tool's type string in the Claude API is `computer_toolset_20260801`.